Choosing a smaller Claude model does not guarantee a shorter end-to-end wait for an agent task. In a test of 154 tasks reported in the Claude latency optimization cookbook on November 2, 2026, Sonnet 5.5 had median task times of 3.5–5.4s. The lowest-priced settings, at roughly $0.002–$0.003 per task, needed 7.0–9.7s at the median and 22.8–33.1s at the 90th percentile, the longest in the test. Those settings belonged to Haiku 5.5 at medium and high effort.